Eight kinds of information can be reviewed through Claude once a user has authorised a connection to their Scalable account: portfolios, holdings, performance, cash, transactions, Overnight Savings, fixed-term accounts and market information. A user might, for example, ask Claude about their holdings or their cash. The integration that provides this access is the Scalable Capital plugin in the Claude marketplace on claude.com.